Qodo Merge is the pull request review product from Qodo, powered by Claude. It provides instant reviews at pull request time, a stage where delays often bottleneck releases. Anthropic's customer story on Qodo reported that Qodo Merge processed approximately 1 million pull requests per quarter across enterprise customers, and it said the reviews catch issues that humans miss.